**403 despite the permission: checks for Claude Tag federated connections**

A 403 that persists when the AWS role or Google identity already has the permission calls for three more checks in Claude Tag's federated agent access:

- **Revoked AWS sessions:** AWS denies requests until Claude signs in again.
- **Another AWS policy:** a bucket policy, permissions boundary, or service control policy may deny the action.
- **No token:** Claude's requests may be arriving without any credential attached.